The `state` of an organization webhook endpoint (beta, Claude API) stays `enabled` while Anthropic can't use the customer-managed encryption key that the endpoint depends on. Events are still lost during that time: Anthropic drops whatever it can't deliver and doesn't send it later. Deliveries resume once Anthropic can use the key again. At that point, catch up on missed events by checking the resources behind your event types, for example by listing your encryption keys and validating each one.